**One name, three jobs: how MCP server names work in Claude Managed Agents**

In Claude Managed Agents (beta), an agent reaches a remote Model Context Protocol (MCP) server through an entry in its `mcp_servers` array. Each entry has a `name` that you choose, and that string does three things.

First, it identifies the connection. The name is required, can be 1–255 characters long, and must differ from every other server name on the same agent. It sits beside two other required fields: `type`, whose only accepted value is `"url"`, and `url`, the server endpoint, limited to 2,048 characters. One agent can hold up to 20 such entries.

Second, it links the server to its tools. The `tools` array needs an `mcp_toolset` entry whose `mcp_server_name` repeats the name. The link is checked in both directions: the API rejects an agent with a server that no toolset references, and it rejects a toolset that names a server that was never declared.

Third, it labels activity. When a session runs, MCP tool events in the session event stream show the server's name, so a descriptive choice such as `github` makes the stream easier to follow.

A different `name` appears inside a toolset's `configs` array, and you do not choose that one. It is the bare tool name that the server itself reports:

```json
{
  "type": "mcp_toolset",
  "mcp_server_name": "github",
  "configs": [{ "name": "delete_repository", "enabled": false }]
}
```

Here `github` is your label and `delete_repository` is the server's.

The linking field is spelled differently in some SDKs: `mcpServerName` in Java and PHP, `McpServerName` in C#, and `MCPServerName` in Go. The array of servers follows the same pattern as `mcpServers`, `McpServers` and `MCPServers`, and the endpoint field is `Url` in C# and `URL` in Go.